Having agreed to the zero data retention (ZDR) terms is not enough for a platform whose customers apply straight to Anthropic for Enterprise Frontier Safeguards (EFS). During organization setup on Claude Platform, it must also accept the EFS terms. Such a platform skips the usual sequence of eligibility check, profile marking and approval wait, and instead follows the flow for onboarding a customer who applies to Anthropic.